**`agent.custom_tool_use` and its two start signals**

`agent.custom_tool_use` is the event by which a Claude Managed Agents session asks the client to run one of the client's own tools. In a session created with async tools, its `evaluated_permission` field determines the starting point:

- `allow`: the event is the signal, and the tool starts right away.
- `ask`: the client allows or denies the call. If it allowed the call, the tool starts when the server echoes the confirmation back.
- `deny`: the client does not run the tool.

No idle event is needed before any of these steps.